**Worked Example: Planning an Offsite with Claude Whiteboards**

Suppose a group on a Claude Team plan needs to plan an offsite meeting and wants to collect ideas in one place. Claude Whiteboards, which Anthropic's changelog lists under the Artifacts feature, suits the job because it puts the whole team and Claude on one shared board for brainstorming.

The first question is whether the feature is available. According to Anthropic, Claude Whiteboards is on by default on Team plans, so this group's plan starts with it enabled. The plan matters for sharing as well. Had the organizer been on the Free plan, the board could not be shared by link or invite.

Each member adds notes to the board, covering session topics, possible venues, and goals for the day. Once the notes pile up, the group has Claude group them by theme, one of the tasks Anthropic says Claude can perform on a board. Next, the team asks Claude to map out a plan for the offsite.

The last step is getting the work into a form that can be read or presented. Claude can turn the board into a doc or a deck, so the group chooses a deck for its next meeting. A doc would be the other option if the organizer preferred a written record.